Streamlit, a Python framework, supplies the chat interface for test-deploying Anthropic's example Claude customer support agent. The interface is set up by `main()` in `app.py`, and the file ends by calling it:

```python
if __name__ == "__main__":
    main()
```

Start the program from a terminal:

```bash
streamlit run app.py
```

Because Streamlit is Python, the interface is shown in Python only. The `ChatBot` class, which encapsulates the interactions with the Anthropic SDK, is the piece that you can port to any language.